The Messages API is the one API through which Claude's extended thinking is listed. Extended thinking is the deprecated setting that gives Claude a reasoning token budget with `thinking.type: "enabled"` and `budget_tokens`. The same holds on each supporting platform: the Claude API, Amazon Bedrock, Amazon Bedrock (bedrock-runtime), Claude Platform on AWS, Claude Models on Google Cloud (Anthropic managed and Google managed), and Microsoft Foundry hosted on Azure or on Anthropic. The supported models vary from one platform to another, and Managed Agents does not offer the setting.